**Ran the Claude Desktop import in Claude Code. How do I check it worked, and can the servers go in my user config?**

To confirm that the MCP (Model Context Protocol) servers came across from Claude Desktop, list the servers Claude Code knows about:

```bash
claude mcp list
```

The servers you selected in the import dialog should show up in that output. For the second part, pass `--scope user` when you run the import, and Claude Code adds the servers to your user configuration:

```bash
claude mcp add-from-claude-desktop --scope user
```

Keep in mind that `claude mcp add-from-claude-desktop` only works on macOS and Windows Subsystem for Linux (WSL).